A router in a patent-search product picks among several Claude models depending on query difficulty. The developer wants to add one more model to the pool and assumes the company's existing no-storage agreement spans every model the Claude API offers.

Some models carry their own rule. Covered Models require 30-day data retention unless your organization qualifies to use them with zero data retention. They are the exception to the default that conversation content, meaning prompts and Claude's outputs, is not retained. A Legacy zero data retention (Legacy ZDR) arrangement does not cover them automatically. Anthropic's model-specific data retention requirements list the Covered Models and the Legacy ZDR rule for each. The developer should check the candidate against that list and, if it appears, read its rule and confirm whether the organization qualifies before adding it to the router.